A computer science student has written a function that prepares tool arguments for HTTP headers in a Model Context Protocol (MCP) client. She needs known inputs and outputs for unit tests instead of trusting her own arithmetic.

SEP-2243 (created 2026-02-04, Final), the proposal that standardizes headers on MCP's Streamable HTTP transport, gives worked examples of `Mcp-Param-{Name}` headers, which mirror parameters that a server marks with `x-mcp-header`:

| Input | Expected header |
| - | - |
| `"us-west1"` | `Mcp-Param-Region: us-west1` |
| `"Hello, 世界"` | `Mcp-Param-Greeting: =?base64?SGVsbG8sIOS4lueVjA==?=` |
| `"line1\nline2"` | `Mcp-Param-Text: =?base64?bGluZTEKbGluZTI=?=` |

The first input is plain ASCII and travels unencoded. The second contains non-ASCII characters and the third contains a newline, so both become Base64 of their UTF-8 form between the lowercase markers `=?base64?` and `?=`. Since the SEP omits changes made after finalization, she also checks the current MCP specification.